# Design note: Claude Code policy delivery with two providers

**Context.** Most of our developers use Claude Code on Claude for Teams / Enterprise, the default recommended provider, which bundles Claude Code and claude.ai in one subscription and leaves us no infrastructure to run. One platform group uses Claude Console, the provider intended for API-first organizations or those wanting pay-as-you-go billing. Both groups must receive managed settings, the organization policy that Claude Code applies over local configuration.

**Decision.** We use two delivery channels, which is the setup for an organization that mixes providers: server-managed settings for claude.ai users, plus a file-based or plist/registry fallback for everyone else.

**Channel 1: server-managed settings.** We publish policy from the claude.ai admin console. That route requires a Claude for Teams or Enterprise plan, so it covers the main group. Claude Code fetches the settings when it starts and refreshes them every hour during a session. Nothing has to be deployed to endpoints.

**Channel 2: OS-level policy as the fallback.** We write policy to these locations:

| Platform | Location |
| :- | :- |
| macOS | `com.anthropic.claudecode` plist |
| Windows | `HKLM\SOFTWARE\Policies\ClaudeCode` |

Two properties made this our fallback. Both locations work with any API provider, so the Claude Console group is covered. Both also need admin privileges to write, which makes them resistant to tampering.

**Known limit.** The plist and HKLM mechanism exists only on macOS and Windows. Linux machines outside the claude.ai group need the file-based fallback, `managed-settings.json`, which is available on all platforms.